**Keeping video subscriptions in step with a Zoom session**

Video subscriptions in a Zoom Video SDK for Windows app are managed by hand, in response to session events. When you join, `onSessionJoin` is where you subscribe to your own video. New remote users are subscribed in `onUserJoin`. If video is turned on or off, `onUserVideoStatusChanged` is where the app re-subscribes, and `onUserLeave` is where it unsubscribes and cleans up. The Zoom plugin's `video-sdk/windows` skill flags this manual, event-driven requirement as critical and calls it the Event-Driven Subscription Pattern.